Optiver reported that, with Claude, connecting to a new exchange took about one week instead of four. The trading firm's result is 4x faster, or a 75% cut in time to market. About 90% of the connectivity code written by agents was ready for engineer review, while 10% needed cleanup. The firm used Claude Code for this work.